**Matching the app registration to the connector in Claude for Government**

When members sign in to an MCP server through an app that the agency registered ahead of time, the registration and the Claude for Government connector have to agree on the callback address. One way to make them agree is to list Claude Desktop's own address, `http://127.0.0.1:53280/callback`, as a redirect URI on the registered app. If the app was registered with `localhost` or a different port, the administrator adjusts the connector wizard instead: **Callback host** covers the host and **Callback port** covers the port. This setup belongs to the authentication option named **OAuth (pre-registered app)**.